To cap the network access that a kind of Claude Managed Agent can ever obtain in its NVIDIA OpenShell sandboxes, a person writes the maximum into one file and signs it. An unsigned file, or one changed since signing, is accepted nowhere in the `openshell-policy` quickstart (anthropics/claude-quickstarts). OpenShell refers to such a file as a boundary policy, while the quickstart calls it the ceiling and keeps one for each kind of agent at `policy/profiles/<p>/ceiling.yaml`.